`response["stream"]` is the stream object inside the initial response from Amazon Bedrock's `converse_stream` function. The call returns that initial response immediately, without waiting for the full reply to be generated. The stream object is a generator, meaning Python code pulls items from it one at a time. It yields events as Claude produces text, and each event carries a small chunk of the overall response. Here `client` is the Bedrock client, `messages` holds the conversation and `model_id` names the Claude model:

```python
response = client.converse_stream(messages=messages, modelId=model_id)

for event in response["stream"]:
    print(event)
```